**Earlier key names in the Claude Desktop bootstrap v1 schema**

`bootstrap-config-v1.schema.json`, the flat-format JSON Schema for configuration that a bootstrap server returns to Claude Desktop, lists four keys under their earlier names: `coworkEgressAllowedHosts`, `coworkSessionRetentionDays`, `coworkVmDiskSizeGB`, and `coworkVmIpv6Enabled`. Claude Desktop 19.28495.0 or later accepts the newer names of these four as well. Two more keys were renamed, both for endpoint detection and response (EDR), but they don't appear in the bootstrap schemas.